**Q: I have a task description, a recording of one good run, and a list of known quirks in the app. How do I turn that into prompts for Claude's computer use tool?**

Each piece has a place. Rewrite the task description so it is well defined and gives explicit instructions for every step, for example which application to open, which menu to choose and what to enter.

The good run is useful if the task or UI interaction repeats. Include example screenshots and tool calls from that successful outcome in your prompt.

Put the quirks in the system prompt as explicit tips. That is the right home for issues you keep running into, and for instructions about tasks you know in advance Claude has to complete.